Who clicks the button when Claude works through a web page? The developer's own code does. Claude only asks for an action, and the application that runs the browser performs it and reports the outcome as a `tool_result`. A tool that divides the work this way is called client-side, and the Claude API's version for web browsers is the browser use tool (`browser_toolset_20260801`). It is unavailable in Managed Agents, and it works with Claude Opus 4.8 and later, Sonnet 5 and later, Haiku 5.5, and Fable and Mythos models.